A chief medical officer facing a middling forecast asks whether failure would come from a drug that barely works or from bad luck in the trial, and whether enrolling more patients would help.

The sim_finalize prompt of the Clinical Trial Forecast skill (anthropics/life-sciences) asks Claude for figures aimed at these questions. PTS is the simulation's probability-of-success figure. `epistemic_decomposition.png` is a heatmap of PTS by quintile of the true effect × quintile of the control rate, separating a "weak drug" from an "unlucky trial". `pts_vs_n.png` plots PTS against a sample-size multiplier. `pos_sensitivity_curve.png` plots conditional probability of success against the true effect on the primary endpoint. `tornado.png` shows PTS at each key parameter's 10th/90th percentile, sorted by swing. `endpoint_binding.png` gives each endpoint's success probability and its probability of being the binding constraint.